**Sending the history back after tools have run in MCP sampling**

Once an MCP server has executed the tools that the client's LLM requested, its next request carries the conversation so far: first the user's question, then the assistant turn containing `tool_use` blocks, and last a user turn containing `tool_result` blocks. All three go in the `messages` field of a new `sampling/createMessage` request, which also repeats the `tools` array.

```json
"messages": [
  {"role": "user", "content": {"type": "text", "text": "What's the weather like in Paris and London?"}},
  {"role": "assistant", "content": [
    {"type": "tool_use", "id": "call_abc123", "name": "get_weather", "input": {"city": "Paris"}},
    {"type": "tool_use", "id": "call_def456", "name": "get_weather", "input": {"city": "London"}}]},
  {"role": "user", "content": [
    {"type": "tool_result", "toolUseId": "call_abc123", "content": [{"type": "text", "text": "Weather in Paris: 18°C, partly cloudy"}]},
    {"type": "tool_result", "toolUseId": "call_def456", "content": [{"type": "text", "text": "Weather in London: 15°C, rainy"}]}]}
]
```

This applies to clients declaring `sampling.tools`. Protocol version `2026-07-28` deprecated sampling, which new implementations SHOULD NOT use.